List chats supplies information that the Compliance API's Delete project response omits. When a Claude Enterprise organization deletes a project in claude.ai's new projects experience (`is_coordinated: true`), the response does not say which chats were affected, and those chats can sit in any project or in none. To find the project owner's chats for export beforehand, put the owner's ID in `user_ids[]` and send no `project_ids[]` filter:

```
GET /v1/compliance/apps/chats?user_ids[]={user_id}
```

Here `{user_id}` is the ID of the project's owner.